Role-based permissions in Claude's Enterprise-managed auth (Team and Enterprise plans) allow a connector to be piloted with one team. On the Roles step of Managed authorization setup, the admin selects only that team's custom role and leaves the built-in roles unchecked. Members on the User, Admin, Owner or Primary Owner role then don't get the connector. To expand the pilot, the admin clicks "Edit" next to Applied roles on the connector's Configuration tab and adds "User, Admin, Owner, Primary owner" or more custom roles.